**Q: I planned to test App Attest auth for Claude entirely in the Simulator. Anything wrong with that plan?**

Yes: App Attest doesn't function in the Simulator, so that plan can't work. When you develop with Claude for Foundation Models, the beta Swift package for Apple's Foundation Models framework, and App Attest is not in use, you need a Developer API key scoped to one workspace. Get it from the Claude Console at `https://platform.claude.com/` and supply it through `auth:`:

```swift
auth: .apiKey(ProcessInfo.processInfo.environment["ANTHROPIC_API_KEY"] ?? "")
```

That key covers development. For release, the app needs App Attest or a proxy on your own back end.